The Xero plugin in the Claude marketplace lists 20 tools. Their names follow one pattern almost throughout: 19 of them begin with the prefix `get_`, as in `get_cash_position`, `get_invoices` and `get_contacts`. The single exception is `show_invoices_summary`, which begins with `show_`. The plugin gives Claude read-only access to a user's Xero financials.